**My Agent Skill began as one file and now needs a lot more material. Won't adding all of it bloat Claude's context every time the Skill runs?**

Not if you structure it for progressive disclosure, which means Claude loads detail only when it needs it. A basic Skill is a lone `SKILL.md` holding metadata in YAML frontmatter and instructions in Markdown. As it grows, it becomes a directory with additional content bundled next to that file. The role of `SKILL.md` shifts to an overview that points Claude to the detailed materials, much like the table of contents in an onboarding guide. A PDF Skill, for example, can keep its quick start in `SKILL.md` and refer to `./forms.md`, which Claude reads when a form has to be filled.